A Claude agent, meaning Claude supplied with a goal and a set of tools, gets its real power from Claude's ability to combine simple tools in unexpected ways. Each tool can be basic on its own. In Claude Academy's course on Claude with Google Cloud's Vertex AI, just three datetime tools (`get_current_datetime`, `add_duration_to_datetime` and `set_reminder`) are enough to handle diverse requests, from telling the time to setting a reminder for next Wednesday, because Claude picks and chains them for each request.